**Q: I've used Promptfoo to compare prompts against LLM providers before. How does the claude-cookbooks RAG cookbook bend that setup to test only retrieval?**

It changes both halves. On the prompt side, the retrieval evaluation in Anthropic's Retrieval Augmented Generation (RAG) cookbook skips supplying a new prompt each time and merely passes the `{{query}}` through to each retrieval "provider". On the provider side, it does not use a standard LLM provider. The cookbook's authors wrote custom Promptfoo providers instead, one for each retrieval method found in the `guide.ipynb` tutorial notebook. So each query goes to every retrieval method, and those methods are what gets evaluated. This setup is defined in `promptfooconfig_retrieval.yaml`.